**Showing developers a message at gateway sign-in**

An administrator can show developers a short message when they sign in to a Claude apps gateway, for example to say who the gateway is for and whom to email about access. The message is readable by anyone able to reach the gateway, not only by the organization's own developers. It is set with the `login_notice` key in `gateway.yaml`:

```yaml
login_notice: This gateway is for Example Corp staff. For access questions, email it-help@example.com.
```